**Q: Writing up the data flow for MCP tunnels. Who carries the traffic, what can they read, and what's the retention status?**

For MCP tunnels on Claude Platform (research preview), the transport runs on Cloudflare's network. Cloudflare gets connection metadata, such as connection timing and byte volume, but request and response payloads stay unreadable to it. The reason is inner TLS, the encryption layer from Anthropic's back end that ends at the proxy in your network, using a certificate held only by you. On retention, record that the feature is not eligible for zero data retention (ZDR). List these as separate points: payload encryption limits what Cloudflare sees, and it does not make the feature ZDR-eligible.